**Saving the transcript before compaction and the summary after it**

Conversation compaction in the Claude Agent SDK produces a summary, and hook callbacks can run on either side of it. To archive the complete transcript ahead of summarizing, hook the compaction request, which is the `PreCompact` event in both the Python and TypeScript SDKs. To log the summary that was generated, hook the completion of compaction, which is `PostCompact`; that event is missing from the Python SDK and works only in TypeScript.